**Q: I signed in to Claude Code a while back, but now first-launch setup is asking me to log in as if I never did. Could my old login have gone stale?**

Yes, an expired sign-in is one of the causes. Claude Code can normally skip the first-launch login prompt after an earlier sign-in. If that sign-in has expired and Claude Code can't refresh it, setup shows the login prompt instead of skipping it. The fix is simply to log in again at the prompt. Expiry isn't the only possible cause: an organization restriction (`forceLoginOrgUUID`), a required login method (`forceLoginMethod`), or a Claude Code version before v2.1.290 can also bring the prompt back.